Someone who wants pharmaceutical drug and clinical trial intelligence inside Claude can find it among the connectors in the Claude marketplace on claude.com. The connector that supplies this information is powered by Springer Nature and is named AdisInsight. Installation goes through the link labeled "Add to Claude" on the AdisInsight listing page, and that link opens in a new tab.